# Four mistaken assumptions about the Compliance API

**"The key that calls Claude models will work here too."**
A Claude API key starts with `sk-ant-api03-` and is valid for model calls on the Claude API. Paths under `/v1/compliance/*` don't accept it. They take either a Compliance Access Key, whose prefix is `sk-ant-api01-`, or an Admin API key, whose prefix is `sk-ant-admin01-`. The Compliance Access Key and Claude API key prefixes look nearly alike, so check the digits.

**"Every Compliance API caller needs one of those keys."**
Two platforms differ. Callers on Claude Platform on AWS and on Claude Models on Google Cloud (Anthropic managed) authenticate with that platform's credentials in place of a key.

**"Disabling the API wipes what it collected."**
Turning the Compliance API off removes nothing that was already recorded. The earlier events remain, and recording starts again once the API is back on. The loss lies in the interval itself, because activity that went unrecorded then can't be recovered.

**"Someone could switch it off without leaving a trace."**
The Activity Feed, the record of who did what and when in an organization, captures the switch. Both disabling and re-enabling in Claude Console are logged with the activity type `org_compliance_api_settings_updated`, which shows the person responsible and the time. This entry is a deliberate exception to the pause in recording. Access Transparency events are also exempt, so an organization enrolled in Access Transparency keeps accumulating them while the Compliance API is off.